Nobody at Tomasz's architecture practice can finish signing in to Claude. The firm's Entra ID tenant has a Conditional Access policy that blocks sign-ins where a user types a code on a Microsoft page, and Tomasz would also prefer to keep **Allow public client flows** switched off on the app registration.

The practice uses Claude Desktop on 3P with Azure AI Foundry, so the fix is the managed-configuration key `inferenceFoundryAuthFlow`, available since version 1.19367.0. Setting it to `browser` runs Entra ID sign-in in the system browser instead of the default device-code flow. Conditional Access policies that block device-code sign-in do not affect this flow, and it works with **Allow public client flows** disabled.

One registration step is required. In the Entra ID app registration, Tomasz adds this address under **Mobile and desktop applications**:

```
http://127.0.0.1/callback
```